Ravi, a developer at a market research firm, has survey exports that analysts want Claude to crunch. So far he has pasted rows into prompts, and he is thinking about writing his own function for every calculation.

Two Claude Platform features together fit his need. The Files API is how a developer uploads files. The code execution tool, one of the tools Anthropic provides, lets Claude run Python on those uploaded files. Ravi would upload the exports with the Files API and add the code execution tool, so that Claude computes results in Python. The Claude Academy course "Tool use with the Messages API" teaches this setup, and trying it himself takes an API key from a Claude Console account.